**Does `client.files.download()` take a destination path? A skill generated a file through the Claude API and I want it on my drive.**

You pass `download` the file's ID, and the path goes into a second call. With the Anthropic Python SDK, the first call fetches the Files API file and returns an object, and that object's `write_to_file` method saves it:

```python
import anthropic

client = anthropic.Anthropic()

file_content = client.files.download("file_011CNha8iCJcU1wXNR6q4V8w")
file_content.write_to_file("output.txt")
```

Replace the ID with your own and pick the filename you want. Your case qualifies because a skill made the file: downloads are limited to files created by the code execution tool or skills, and user-uploaded files are excluded. The Files API is out of beta, so `client.files` needs no beta header, though it does need SDK 0.124.0 or later.